The analysis tool, the Claude.ai feature that let Claude write and run JavaScript code, launched on October 24, 2024 as a feature preview. Anthropic made that preview available to all Claude.ai users. Feature previews were options that users turned on themselves, so a person who wanted the analysis tool enabled it after logging into Claude.ai.